Where a tool call executes determines how an Anthropic-provided tool on the Claude API is classified. If Anthropic's own infrastructure does the work, it is a server tool. If Anthropic supplies only the schema and your application must run the call, it is a client tool. The distinction doesn't change where you list them: both sit in the request's `tools` array next to any tools that you define yourself.